The AWS credential precedence chain is the ordered list of places where a Claude Platform on AWS client looks for credentials. It follows the standard order:

1. Explicit constructor arguments.
2. The environment variables `AWS_ACCESS_KEY_ID`, `AWS_SECRET_ACCESS_KEY` and `AWS_SESSION_TOKEN`.
3. The shared profile.
4. An assumed role or instance metadata.

A location higher in the list takes precedence over one below it. Claude Platform on AWS is Anthropic's own service reached through AWS, with SigV4 authentication and AWS IAM access control.